A real estate listing generator has always ended its requests with a few words of Claude's reply already written. After the developer changes the model to Claude Sonnet 5.6, every call fails with a 400 error.

That last `assistant` message in `messages` is a prefill, and support for it in the Claude API depends on the model. Claude 4.5 and earlier models accept a prefill unless the model is retired on the platform in use, in which case all requests to it fail. Every other model, Claude Sonnet 5.6 included, returns a 400 error.

The developer needs an alternative. He removes the trailing `assistant` message so that `messages` ends with a `user` message. For JSON that follows a schema, structured outputs make the response conform. For another format, he describes it in the `system` field, then checks the response in code, since an instruction doesn't guarantee how the text starts.